Omar tracks a migration with a spreadsheet, asking each colleague whether they have brought over their old Claude.ai chats. He also checks remote servers by hand to see whether they run the sandbox he configured.

Claude Desktop v2.26454.0 (2026-10-06) added two telemetry events for third-party deployments that cover both chores.

The first, `desktop_claude_ai_import`, went into the desktop OpenTelemetry export at log level `info`. It was logged for each Claude.ai history import made by sign-in or from a file. For an import by the built-in Claude.ai sign-in, it named the organization the history came from.

The second was an event sent to the OTLP collector, the service that receives the OpenTelemetry data, when an SSH host wasn't running the sandbox the configuration asked for. Omar can watch his telemetry for both events, looking at `info` level for the import event.